The runbook at a library-cataloging vendor says that every piece of infrastructure comes from code, with no manual clicks. A site reliability engineer is asked to list the exceptions for the workspace that will serve customers under the new safeguards program.

For an Enterprise Frontier Safeguards (EFS) workspace on Claude Platform, the Admin API normally does the job, and two cases call for the Claude Console instead.

The first is known in advance. If the vendor needs approval of a user profile for its whole application, the workspace is created in the Console, because the Console can request that approval.

The second shows up at run time. If the Admin API request to create the workspace returns `baa_confirmation_required`, the engineer creates the workspace in the Console. In both cases an Organization Admin follows **Create workspace** on the Workspaces page and selects **Enterprise Frontier Safeguards**.